Vi-CELL BLU cell counter fields for size and shape are mapped to the Allotrope Simple Model (ASM) by the field classification guide of the instrument-data-to-allotrope skill, part of the Bio-Research plugin. Average diameter (μm) becomes `average_total_cell_diameter`, Average viable diameter (μm) becomes `average_live_cell_diameter`, and Average circularity becomes `average_total_cell_circularity`. Three further instrument fields are marked as data-processing fields: Cell type (`cell_type_processing_method`), Dilution (`cell_density_dilution_factor`) and Min/Max Diameter (`minimum/maximum_cell_diameter_setting`).